An IT administrator at a logistics company keeps a spreadsheet of every release of the company's code review plugin for Claude, typing in each new entry when a colleague remembers to mention it. The spreadsheet is always a release or two behind.

The Claude Plugins API can supply that history directly through its List Plugin Versions endpoint:

```
GET /v1/organizations/plugins/{plugin_id}/versions
```

She replaces `{plugin_id}` with the Plugin's ID, which carries the prefix `plugin_`, as in `plugin_01JyHfbRkZvD1gW7oTqXc3Ne`. The response lists that Plugin's versions with the newest first, so recent releases appear at the top.

Her company runs on Claude Enterprise, which matters: the Plugins API serves Claude Enterprise organizations only. Claude Platform (Claude Console) organizations and organizations with HIPAA readiness enabled cannot use it.